A contractor named Tomasz has finished a job for a client that hosts its own Bitbucket Data Center server. Weeks ago he let Claude Code talk to that server to get his pull requests ready, and now he wants it to quit sending his login there.

The commands involved are `/ship`, which opens a pull request, reviews it, and works on feedback, and `/steward`, which skips the review on an open pull request. Once a self-hosted GitLab or Bitbucket Data Center server is connected, both commands send the saved password or token to that server's web API. For that reason, connect only a server that you trust.

To stop it, Tomasz opens `~/.claude.json`, finds `codeHostReads`, and changes `yes` to `no` under it.